Installing a header-rewriting middleware once, at construction, works for only some of the Ruby SDK's Claude clients. Consider `send_x_api_key`, a lambda that shifts the API key from `authorization` to `x-api-key` for a proxy or gateway under API version `2026-10-21`:

```ruby
send_x_api_key = lambda do |req, nxt|
  next nxt.call(req) unless req.headers["authorization"] == "Bearer #{api_key}"
  nxt.call(req.with(headers: {**req.headers.except("authorization"), "x-api-key" => api_key}))
end

client = Anthropic::Client.new(api_key: api_key, middleware: send_x_api_key)
```

That last line has no counterpart on `Anthropic::AWSClient`, which accepts no `middleware:` argument. There, every request passes `request_options: {middleware: send_x_api_key}`.